**Q: Am I right that the last step of plugin-dev's workflow reuses the scripts from the hooks skill?**

You are. In the development workflow of Anthropic's plugin-dev toolkit for Claude Code plugins, the final stage is Test & Validate, and it uses three utilities from the hook-development skill: `validate-hook-schema.sh`, `test-hook.sh` and `hook-linter.sh`. The toolkit's README shows them run like this:

```bash
# Validate hooks.json structure
./validate-hook-schema.sh hooks/hooks.json

# Test hooks before deployment
./test-hook.sh my-hook.sh test-input.json

# Lint hook scripts for best practices
./hook-linter.sh my-hook.sh
```

The first script checks the structure of `hooks.json`, the second tests a hook before deployment, and the third lints a hook script for best practices.